**Questions about continuing after a mid-stream Claude Fable 5 block**

*Fable 5 started streaming and a safety classifier then blocked the request. Can my app save the partial response as a finished assistant message and send it to Opus 4.8?*

It should not. An app that continues without server-side fallback uses the grant found in `stop_details`, the response field that describes the block. A block in the middle of streamed output sets `fallback_has_prefill_claim: true` there, alongside the fallback credit token. The grant permits the next Opus 4.8 request to append the partial output as an assistant prefill, meaning a started reply that the model continues. Opus 4.8 requests normally do not allow this.

*Which parts of the truncated response cause trouble?*

Two kinds are known to fail. A `tool_use` block that was cut short is unparseable JSON. Thinking blocks written by a different model will break the next call. The rule is to omit `thinking`, `tool_use` and other blocks that come before the fallback.

*Where is server-side fallback an option instead?*

It is available on the native Claude API and Claude Platform on AWS. It is not currently offered on Amazon Bedrock, Vertex AI, Microsoft Foundry or the Message Batches API.

*After the turn completes, which model does the response name?*

The `model` field of a Claude API response identifies whichever model actually produced the answer. A request addressed to `claude-fable-5` and served by the fallback therefore reports Opus 4.8.